With a Claude organization's IP allowlist turned on, the beta Admin API rejects a write that omits the caller's own address. The response is a 400 that reports the address in `error.details.current_ip`, so you can include a range covering it; the code is `ip_allowlist_would_lock_out`. An empty list is refused as well while the allowlist is on. Retain at least one range, or disable the allowlist in settings beforehand, to avoid that 400, coded `ip_allowlist_cannot_remove_last_range`. Both codes appear in `error.details.error_code`.